Tunnel maximums limit whether a certificate authority (CA) created by the setup component fits on the correct tunnel when a Claude Enterprise MCP tunnel's ID is being fixed. An Owner checks **Certificates** on that tunnel's page. If two other CAs there aren't revoked, an unused certificate on that tunnel is revoked to make room. Next, the operator asks the Owner for a setup token for the correct tunnel. For a research preview tunnel, these steps hold only on release 3.0.0 or later.